Wei's Claude Code extension won't load, and the error points at a file without saying where in it to look. He is used to getting a line number and suspects the message was cut off.

It wasn't. His extension is a mod, and the line gives its name, `hooks module did not load:`, the file's name, and one of these reasons:

```text
code nested too deep to scan (the parser stopped: <message>)
the engine ran out of stack loading the file (code nested too deep): <message>
```

Both mean that code in one file of the hooks module is nested so deeply that Claude Code ran out of stack reading it. Neither gives a line number or says what kind of code is nested. Wei must find the most deeply nested part himself and rewrite it to nest less. Anyone who installed the mod without writing it should ask its author.